**Q: In Zoom Component View, `user-added` gives me one user object for the person who just joined, right? I was going to read `payload.displayName`.**

That's mistaken: the payload is an array. All three user events in Zoom Meeting SDK Web Component View deliver arrays. `user-added` carries the users who joined, `user-removed` the users who left, and `user-updated` the users whose properties changed.

The display name therefore sits on each element of the array. The Component View skill in the partner-built Zoom plugin (anthropics/knowledge-work-plugins) loops over the `user-added` payload with `payload.forEach` and reads `displayName` from each user:

```javascript
client.on('user-added', (payload) => {
  payload.forEach(user => {
    console.log('Name:', user.displayName);
  });
});
```